`memory_versions.retrieve` fetches one historical snapshot from a Claude Managed Agents memory store, a public beta feature for text files that persist across sessions. It takes the version's `memver_...` ID as its first argument and the store's ID as `memory_store_id`. The text of that snapshot is then available as `version.content`. In the Python SDK:

```python
version = client.beta.memory_stores.memory_versions.retrieve(
    version_id, memory_store_id=store.id
)
print(version.content)
```